Each morning Emeka launches Claude Code and sees the same startup warning about a line he pasted into his settings months ago. It says that his `Read(*)` rule `adds nothing to Read's default`. He has left the line alone for fear of breaking file reading.

He can delete it. `Read(*)` is a permission rule, an entry that pre-approves, denies, or requires approval for a Claude Code action. When the startup warning gives that message, the rule can be removed from the settings file. Read-only actions such as file reads already need no approval within the working directory and additional directories. If Emeka isn't sure which file holds the line, the `/permissions` dialog lists all permission rules together with the `settings.json` file each one comes from.